**Q: I wrote a skill for my Claude Code plugin that has Claude run a bundled script. I figured the Bash tool's shell would already know `CLAUDE_PLUGIN_ROOT` as an environment variable. Doesn't it?**

It doesn't. `CLAUDE_PLUGIN_ROOT`, `CLAUDE_PLUGIN_DATA`, and `CLAUDE_PROJECT_DIR` are absent from the environment of commands that Claude runs through the Bash tool, whether in the main session or in a subagent.

Put the reference in the content itself. In skill, command, and agent content, a `${...}` reference can appear anywhere in the Markdown body, and Claude Code substitutes the path inline when it loads that content. A line in your `SKILL.md` could read:

```markdown
Run "${CLAUDE_PLUGIN_ROOT}"/scripts/format.sh
```

By the time Claude reads the skill, `${CLAUDE_PLUGIN_ROOT}` has become the absolute path of the plugin's installed version.